Sanjay switched off permanent tool approvals at his firm by setting `mcpPersistentAlwaysAllowEnabled` to `false`. Now the finance team's nightly jobs ask for the same MCP tool on each run, and he wants a middle ground.

Claude Desktop on 3P (2.7032.0 or later) gives him `mcpScheduledTaskApprovalLifetimeDays`, which governs standing approvals on scheduled tasks:

- **Unset, the default:** approvals never expire, but they are offered and used only while `mcpPersistentAlwaysAllowEnabled` is `true`. An empty value counts as unset.
- **`1` to `3650`:** each approval lasts that many days, and the option is offered even while `mcpPersistentAlwaysAllowEnabled` is `false`.
- **`0`:** the prompt doesn't offer the option, and stored approvals aren't used.

Sanjay sets `14` and leaves the other key at `false`. He types it carefully, because a value that isn't a whole number from `0` to `3650` is treated as `0`.